Speed of comprehension, rather than visual polish, is what makes a dashboard valuable in Claude for Legal, Anthropic's collection of plugins for legal work. For that reason the project asks that dashboards stay simple and consistent. The rule is written in the dashboard template, which the "Dashboard offer" guardrail references and which sits at `references/dashboard-template.md` in the anthropics/claude-for-legal repository on GitHub.